**Doesn't the Notion connector for Claude have just one tool for listing pages, with recent ones only?**

No, there are four page-listing tools, and recent pages are only one of the categories. The Notion connector in the Claude marketplace lists `notion-list-recent-pages`, `notion-list-favorite-pages`, `notion-list-shared-pages` and `notion-list-private-pages`. Each name follows the same pattern: it starts with `notion-list-`, gives the category (recent, favorite, shared or private), and ends with `-pages`. These four are separate entries from `notion-search` and `notion-fetch` in the connector's list of 24 tools.